**How does an intake run with the legal-clinic client-intake skill wrap up? Does Claude just tell us what to do next?**

Claude offers options and leaves the choice to the lawyer. The client-intake skill in Anthropic's claude-for-legal legal-clinic plugin instructs Claude to end its output with a next-steps decision tree, a set of branches describing possible ways to proceed. The tree is defined in the `## Outputs` section of the plugin's CLAUDE.md file, so the skill refers Claude there for it.

The skill states who does what in one line: "The tree is the output; the lawyer picks." After running `/legal-clinic:client-intake`, you should see the branches laid out at the end, and selecting one of them is the lawyer's call.